Content-farm pages keep turning up in the answers of a home-repair helper. As a workaround, its developer strips unwanted links from each response after the fact, though Claude has already read them by then.

Claude's server tools that access the web, such as web search and web fetch, can limit reachable sites themselves. Two fields on the tool object do this: `blocked_domains` names sites to keep out, and `allowed_domains` names the ones Claude can reach.

```python
response = client.messages.create(
    model="claude-opus-5-6",
    max_tokens=4096,
    messages=[{"role": "user", "content": "How do I fix a dripping faucet?"}],
    tools=[{"type": "web_search_20250305", "name": "web_search",
            "blocked_domains": ["example.com"]}],
)
```

Here `client` is `anthropic.Anthropic()` from the Python SDK. A single request takes one of the two fields and never both, so the developer must choose between excluding a few sites and naming the approved ones, as in `"allowed_domains": ["example.com", "docs.python.org"]`.